A QA engineer at a payroll-software vendor must show whether old instructions hurt the support bot after a model upgrade. Her first attempt changed the model and rewrote the prompt at once, so the result explained nothing.

Anthropic's support-desk prompt-audit evaluation, reported August 8, 2026, offers a design to copy. A prompt audit removes patterns written for an older model. The evaluation used 44 support tickets that Anthropic constructed, graded deterministically. It started from one clean system prompt and built six variants, each adding a single pattern common in prompts for Claude Opus 4.8 and Claude Sonnet 4.6.

Three cases were compared:

1. The older model.
2. The newer model on the same prompt.
3. The newer model after the audit.

Cases 1 and 2 show the upgrade's effect, and cases 2 and 3 show the audit's. The newer models were Claude Opus 5 and Claude Sonnet 5.